A Makefile for a translation service captures an agent's name and uses it in a file name, and the files come out with stray quotation marks. The developer has been stripping them with `tr`. The Anthropic CLI (`ant`) handles this with `-r`, long form `--raw-output`: if the transformed result is a string, it is printed without quotes, following jq semantics. The flag is paired with `--transform`, which picks a field from the response by GJSON path.

```sh
AGENT_NAME=$(ant beta:agents retrieve --agent-id agent_01... --transform name -r)
```

`--transform name` reduces the response to one value, and `-r` drops the quotes, so the shell variable holds the bare text. The unquoting applies only when the result is a string, which makes the pair suited to capturing scalar values.